Colons in the middle of a command puzzle a teacher who is building a homework-feedback tool in her spare time. She found `ant beta:sessions:events list --session-id session_01...` in a colleague's notes and can't tell which word does what.

Every Anthropic CLI command follows one grammar:

```
ant <resource>[:<subresource>] <action> [flags]
```

In her example, `beta:` marks a beta resource of the Claude API, `sessions` is the resource, `events` is the optional subresource after a colon, `list` is the action, and `--session-id` is a flag. A simpler command such as `ant models list` has no subresource.

She can discover the rest from the terminal. `ant --help` lists the resources, and appending `--help` to a subcommand shows its flags:

```sh
ant --help
ant messages create --help
```